A freelance developer has a migration that will take most of a day: hundreds of files, the same kind of change in each. She would like to hand it to Claude Code and go to client meetings, but she has no method for judging the outcome when she returns.

The Claude Academy course Claude Code in Action sets this as its end goal: point Claude Code at hours of work, walk away, and check what it did with confidence. It gets there by teaching her to scope and steer long sessions, write instructions Claude follows, enforce rules that cannot be skipped, hand work to hands-off and scheduled runs, and verify what came back when no one was watching. The course assumes she already uses Claude Code for single prompts and knows basic Git and the command line.